A game studio's build script pages through every revision of its dialogue-writing instructions, looks for `has_more`, and treats the last item as the newest. After the team stopped sending a beta header, the loop broke and the wrong revision was chosen.

The instructions are an Agent Skill, a versioned folder of instructions, scripts and resources under the Skills API on the Claude API. With `skills-2025-10-02`, list responses were `{ data, has_more, next_page }` and versions came oldest first. Without the header, lists return `{ data, next_page }` with no `has_more`. The `limit` ranges from 1 to 1,000 and defaults to 20, and versions arrive newest first.

The script should page with `next_page` and expect the newest version at the start. Any saved page cursor from the beta must be discarded, because cursors from one shape are invalid on the other.